Connectors do not have to be ready on the first day of using Anthropic's AI governance plugin. Someone who adds one after onboarding can run `/ai-governance-legal:cold-start-interview --check-integrations` to have it picked up. The interview records connector status in the plugin config under `## Available integrations`, which Claude is told to write together with `## Who's using this` after checking the connectors. At the same step, the work-product-header logic is folded into the `## Outputs` section already in the config. All of this is specified by the cold-start-interview skill of ai-governance-legal.